# Exercises with solutions: handling async calls correctly

Each exercise assumes async tools on the Claude Messages API. A slow custom tool call receives a result with `status: "running"` and later a late result, and Claude can call the wait tool meanwhile.

**1.** `max_tokens` cuts off a response mid tool call, and you leave it out. Your last `user` message holds a wait call's answer. Another call's final result arrives, and the message has nothing for that call. Should the wait answer be deleted?

*Solution.* No. Add the result and leave the other blocks alone, because the wait answer says how that wait ended. Had the message held the call's first running result, you would replace only that block. For job 12, the replacement is `{ "type": "tool_result", "tool_use_id": "toolu_01", "content": "Job 12: 227 passed, 1 failed: test_login" }`. If you send `thread`, check its limits before changing an earlier message.

**2.** A `tool_addition` block defined `export_data`, a call went async, and a `tool_removal` block withdrew the tool. Is the export's result stranded?

*Solution.* It isn't. Tools added this way can have async calls, and late results are accepted after removal.

**3.** You set `tool_choice` to `any` to force progress, and Claude calls the wait tool. Is this a bug?

*Solution.* It's allowed. The wait tool counts among the request's tools, so `any` may select it and `tool` can name it, provided the model and thinking setting allow forced tool use.

**4.** All async calls have ended, yet `clear_tool_uses_20250919` invalidates the cache with each new ordinary result. Why?

*Solution.* The edit keeps async calls and their results after they end, which can leave the prompt over the default `input_tokens` trigger. Each ordinary result can then clear an older one. Set `clear_at_least` for larger batches.